**Questions about usage, cost and analytics reporting in the Anthropic Java SDK**

*Which usage and cost reports should a new dashboard call?*
Prefer the reports by dimension. Version 3.2.0 of the Anthropic Java SDK (2026-10-23), which also introduced support for message threads, added them and marked the older reports as legacy.

*Can those reports be broken down by parent organization?*
Yes, from 3.7.0 (2026-11-09), which added both filtering and grouping by parent organization to the usage and cost reports.

*Are there generally available (GA) analytics methods?*
Version 3.4.0 (2026-11-02) added GA methods for analytics, along with GA methods for spend limits and role-based access control (RBAC). It also placed `user_profile_id` on External Keys and Workspaces and defined two session error types, `compaction_limit_reached_error` and `tool_use_limit_reached_error`.

*Where does Claude Tag activity appear?*
Claude Tag metrics were added to the analytics summaries and users reports in 3.8.0 (2026-11-10), the release that also added `reply_mode` to Claude Tag Slack channel settings. The Claude Tag endpoints themselves date from 3.3.0 (2026-10-23) and are for Claude Enterprise organizations. Setting a Claude Tag Bundle's instructions takes Update Bundle, added in 3.9.0 (2026-11-16).

*Can the dashboard also be notified of changes by webhook?*
For certain events it can. Organization webhook endpoints began accepting `user_profile.program_status_updated` in 3.7.0. Failure and recovery events followed for external keys in 3.10.0 (2026-11-17) and for external storage in 3.13.0 (2026-11-23).